To ask a question across several documents stored in Box, a Claude user can rely on Box AI from within Claude. Bringing particular files into the conversation is also possible: the user searches for them, then selects or @-mentions them so that they serve as context. Search, file context and cross-document questions all come from the Box connector, listed in the Claude marketplace.